**Q: Every time I've tuned a Claude app for speed, I changed five things at once and couldn't tell which one hurt the answers. Does Anthropic demonstrate a more disciplined approach?**

Yes. The Claude Cookbook's runnable notebook "latency optimization on the Claude API" works in single steps. After building a latency eval for a sample agent, it applies one latency reduction technique at a time. It also checks that output quality stays above a threshold, so speed is never judged alone. That addresses your problem directly: when only one thing changes per step, a drop in quality points to that change. One caution applies before any of this. First engineer a prompt that works well without model or prompt constraints, because cutting latency prematurely might keep you from discovering what top performance looks like.